Halfway through preparing tomorrow's chemistry lessons, a teacher hits the cap on his current Claude session. His usual fix is to make dinner and come back later, but tonight he wants to finish in one sitting.

If his account shows a five-hour reset, that solves the problem. It is one type of limit reset, an offer that Claude gives occasionally to eligible plans. Using it puts the five-hour session limit back to full immediately, so there is no waiting. He can click "Reset for free" on the message that told him he had reached the limit, or open Settings > Usage, click "Reset for free" in the Limit resets section, and confirm with the same button. The action is final: a reset that has been used can't be reversed.